**Why some repository access is missing from a Claude Tag Bundle read**

When a Claude Tag Bundle's GitHub access is read, some of it may not appear. Access to repositories of a personal account is left out, and so is any access that Claude's GitHub App is currently unable to use. What does appear is each repository, under its current name, for which the Bundle gives Claude write or read-only access. The read is Get Bundle Repositories in Anthropic's beta Organization API:

```
GET /v1/organizations/claude_tag/bundles/{bundle_id}/repositories
```